**Worked example: a brand owner builds a design system from one deck**

Priya owns the brand for a small scheduling product. She wants Claude to follow the company's look in new designs, so she sets up a design system in standalone Claude Design at claude.ai/design.

She begins in the project picker, where she clicks the current organization name in the lower left corner, creates a new organization, and completes the onboarding flow. Her only asset at hand is a sales deck. That meets the requirement, because setup needs at least one source: a codebase with a design system or component library, a deck or document reflecting the visual identity, or brand guideline assets such as logos, color palettes, and typography specs. She uploads the deck during onboarding.

Claude generates a design system, and Priya checks the parts it typically includes. She looks at the primary, secondary, and accent colors; the font families, sizes, and weights; components such as buttons, cards, and navigation elements; and layout patterns covering spacing, grid systems, and page structures.

To validate it, she creates a test project by filling in the prompt "Create a landing page for [your product]" with her product's name. The colors match, but the page doesn't feel like her brand.

The remedy for a weak first extraction is additional or different assets, and more sources give Claude more to work with. Uploads are also possible after onboarding, from organization settings, so Priya adds screenshots of the finished marketing site there. A real example like that tells Claude more about a brand's feel than a color palette alone. She then tests again with "Design a dashboard showing [relevant metrics]," naming weekly bookings as the metric.